**Switching from `Converse` to `InvokeModel` moves the user profile ID**

Moving a Claude integration on Amazon Bedrock from one operation to the other changes where the end customer's user profile ID sits in the request body. With `InvokeModel` it is a top-level field (other body fields not shown):

```json
{
  "user_profile_id": "uprof_011CZkZCu8hGbp5mYRQgUmz9"
}
```

With `Converse` it goes one level down (again, other fields not shown):

```json
{
  "additionalModelRequestFields": {
    "user_profile_id": "uprof_011CZkZCu8hGbp5mYRQgUmz9"
  }
}
```

The field is named `user_profile_id` in both operations.